**Do I still have to apply to use fast mode on Opus 5.5?**

No. Anthropic announced in its changelog that fast mode for Claude Opus 5.5 has left research preview, and API users can now use it with that model without requesting access. The request step belonged to the preview period, which is over for Claude Opus 5.5.

The same change removed the need for the `fast-mode-2026-02-01` beta header on Claude Opus 5.5 requests, although nothing breaks if your code still sends it. The announcement is specific to this model: on Claude Opus 5 and Claude Opus 4.8, fast mode is still a research preview.